**Q: I assume mcp-server-fhir gives full CRUD plus bulk export once I've logged in. True?**

It does not. mcp-server-fhir, in Anthropic's anthropics/healthcare repository, has two write tools, `create_resource(type, body)` and `update_resource(type, id, body)`. Both are annotated `destructiveHint`, and both return 403 unless `connect()` was passed a write scope such as `user/*.cruds`. Logging in with the default scope leaves you with read and search only.

There is no DELETE at all, and there is no bulk export (`$export`). Reads happen per resource and are scoped by the clinician's auth only. The server is experimental and pre-release, and its README warns against pointing the write tools at a production EHR.